Helping engineering teams ship high-quality code faster is the goal of an AI-powered code review platform built on Claude and profiled in an Anthropic customer case study. Allis Yao and Paul Sanglé-Ferrière started it, and Yao had earlier led engineering teams at Instagram and Meta. The platform, described as founded by former Instagram and Meta engineers, is called cubic.